Getting tasks done accurately from the decisions made in a meeting is the benefit claimed for giving Claude meeting notes as context. That claim comes from the Claude marketplace listing for Meeting.ai, a connector that lets users record, read, and share their meeting notes with Claude. In the listing's account, the notes tell Claude what was decided, and Claude works from those decisions.